An MCP server that delegates an LLM call to the host and would accept any Claude 3.5 variant can express that with the short string `"claude-3-5"`. The string covers all of those variants because the match is done on substrings. According to the `build-mcp-server` skill's server-capabilities reference, this is how model preference hints work in sampling, the client-supported MCP feature for handing LLM calls to the host.